A data engineer's nightly import passed through a scheduler, a worker and a vendor's API, and each team says the delay happened elsewhere. He needs to see the layers side by side.

The time chart in Anthropic's claude-tag-oncall plugin begins by splitting the subject into lanes, one per layer role, outermost first: caller, scheduler or control plane, worker, child tasks, deliberate waits and retries, and external dependencies. Each lane is named in the subject's own vocabulary. Roles the subject does not have are dropped, so an empty lane is never drawn.

The plugin's charts reference has Claude build each lane's timeline from that layer's own primary source and say which sources it used. Adjacent lanes are then cross-checked, because an outer interval must bracket the inner work it caused. For the import, the scheduler's interval has to enclose the worker activity it set off.